`model_does_not_support_mid_conversation_system` is the validation error Claude Managed Agents returns when a `system.message` event, which appends system context mid-session, is sent to an agent whose primary model does not support it. Claude Sonnet 5 is one such model. Only the primary model is checked, because `system.message` lands on the primary thread only. The models used by subagents are not considered.